Marcus, a sales analyst, keeps Claude open in a browser tab for weeks at a time. An email from IT says that the company's move off Standard and Premium seats finished this morning. He wonders whether he has to do anything or can keep typing in the same tab.

He has one step to take. After the Claude Enterprise seat migration is complete, all employees should log out and log back in. Doing so refreshes the experience and ensures that legacy settings are not cached.

The advice covers everyone in the organization: the Primary Owner, Owners and Users alike. The IT team that sent Marcus the email should tell the whole company to sign out and sign in again once the migration has finished, and the admins should do the same with their own accounts.